**Decision guide: when `inspection-to-capa` blocks, refuses or hands off**

The `inspection-to-capa` skill, part of the Claude for Manufacturing plugin, takes a bad-part finding through a nonconformance report (NCR) to an 8D corrective-action report. These are its instructions to Claude at several points of judgment.

*The violated requirement cannot be found.* Block. The NCR is written against a cited requirement, with quantity and location, and a requirement is never invented.

*A containment location holds no suspect parts.* Record it with a zero quantity. All five locations are addressed, because a reader takes an omission to mean "none there" rather than "not checked."

*The clocks behind different records cannot be shown to agree.* Step 4 puts prior tickets, inspection data and production history on a single zone-aware timeline, and the clocks are verified before any correlation. Without verified alignment, refuse to correlate and state which conclusions survive anyway.

*One cause looks convincing.* Still present ranked candidates at step 5. Each is stated as a causal chain, with supporting and contradicting evidence on every link and the cheapest test that would confirm or kill it. The skill's reason for withholding a single confident verdict is that "a confident wrong root cause closes the investigation and the fix fails."

*A measurement, control limit, ratio or count has to be stated.* Print it from the computation, list it with that computation in the figures block, and quote the block in prose. The block is a required part of the evidence appendix. It keeps the two member skills, `ncr-writeup` and `root-cause-capa`, from reaching different multiples of the same limit when they do the same arithmetic.

*The leading candidate points at purchased material.* Raise the supplier-caused flag, which triggers Chain 5, `supplier-escape-to-alternate-source`.